`claude-opus-5-5` is the `id` shown in the example response of the Claude Models API's Get a Model endpoint (`GET /v1/models/{model_id}`). That response gives the model's `display_name` as Claude Opus 5.5, places it in the `opus` line, and reports its `lifecycle` as `active`. These four fields, excerpted from the larger response, look like this:

```json
{
  "id": "claude-opus-5-5",
  "display_name": "Claude Opus 5.5",
  "lifecycle": "active",
  "line": "opus"
}
```